An online furniture retailer runs its shopper chat assistant and its nightly catalog-description job in separate workspaces of one Anthropic organization. The catalog job keeps getting slowed down, and the on-call engineer wants to see the ceilings for that one workspace rather than for the whole company.

For that view, the Admin API on Claude Platform reports a workspace's rate limits at `GET /v1/organizations/workspaces/{id}/rate_limits`, where `{id}` identifies the workspace. The Python SDK (releases from August 26, 2026 on) nests the call under workspaces and takes the workspace ID:

```python
workspace_id = "<workspace-id>"
for limit in client.beta.organization.workspaces.rate_limits.list(workspace_id):
    print(limit)
```

This endpoint supports pagination, and the Python iterator fetches further pages automatically. In the `ant` CLI the matching command is `ant beta:organization:workspaces:rate-limits list`. The organization-wide report is a different endpoint, `GET /v1/organizations/rate_limits`.